Tomás, a backend developer eyeing product management, has a home-made system: twenty open browser tabs, a notes file of pasted paragraphs, and an evening set aside to stitch it all into a picture of the role and his target companies. The stitching never gets finished.

Research, a feature of the Claude app for in-depth analysis, takes over that assembly work. Tomás does not have to piece the information together himself, because Research searches across his tools and the web and delivers a thorough report with source citations. He enables it from the (+) menu in the chat bar, then names the product manager roles and the companies he wants examined in depth. When a small follow-up comes up later, such as a recent industry event, he can use Web Search, which is meant for quick, specific answers.